A city-planning consultancy collects seven hundred public comments on a zoning proposal, and its agent on Claude Managed Agents (beta) reads them in one long loop. The loop is slow, and the reading fills the agent's context.

Dynamic workflows suit jobs with many pieces: hundreds of documents to review, many sources to cross-check, or one step repeated over many items. The agent writes a program that runs many agents in phases and merges their results. The setting is also recommended for any agent that uses other agents, unless its owner has declined workflows or wants cost kept down. The `system` prompt says when to start a run. Every agent in a run uses tokens, so the session gets a budget, in cents (`"2500"` is $25). Amazon Bedrock does not accept this `multiagent` type.

```python
agent = client.beta.agents.create(
    name="Comment analyst",
    model="claude-opus-5-6",
    system="For a large batch of comments, start a workflow run that reviews them in parallel.",
    multiagent={"type": "multiagent_20261001", "workflows": {"type": "enabled"}},
)
session = client.beta.sessions.create(
    agent=agent.id, environment_id=env.id,
    budget={"type": "limit", "max_list_cost": {"amount": "2500", "currency": "USD"}},
)
```